# Who controls what in a Claude API skill eval

An eval built with `/claude-api build-eval` involves a human user and an AI coding agent. During hillclimbing, rounds of changes and re-measurement can run unattended. Four controls apply, each with its own reach.

| Control | Role of the user | What it does |
|---|---|---|
| `--approve-harness` on `runner-scaffold.mjs` | Passes the flag; the agent never does | Clears the gate that makes the first run exit with code 2 |
| Re-approval in a runner written in another language | Grants it; the agent never does | Lifts the refusal to run after a sha mismatch |
| Allowlist entry for the runner command | Not prompted during unattended rounds | Acts as the security boundary for those rounds |
| Permission prompt on writes to the skill directory | Sees the prompt | Keeps a write there from landing silently |

**What gets hashed.** One scaffold run with `--approve-harness` records a sha of the runner, of any lockfile next to it or in the directory it is run from, and of `_state.json.harness_paths`. A runner in the project's own language hashes the runner file plus `_state.json.harness_paths`.

**Where the hash stops.** It notices edits to the files it digests and nothing more. Changes under `node_modules/`, or to a file missing from `harness_paths`, go unseen, which is why the sha counts as a change detector and the allowlist entry as the boundary.

**Why the last row matters.** A report builder executes every round, unattended, under the user's standing approval. Builders are therefore run only from the skill directory. It lies outside the project, so modifying a file there still triggers a permission prompt, whereas a write in the current working directory could land without notice.